Vanguard Advisor Tools is a connector listed in the Claude marketplace. A connector links Claude to an outside service, and this one brings Vanguard's model portfolio data into Claude. Its listing sums up the offering in one line: "Access Vanguard models data and content from Claude". The listing page carries an "Add to Claude" link for setting the connector up.